**My UI lost the narration between tool calls on Claude Fable 5.2**

*With Claude Opus 5 my chat interface showed little notes from the model between tool calls. After moving to `claude-fable-5-2` they vanished. Where did they go?*

They changed block type. Claude Opus 5 returns that narration as `text` blocks, while Claude Fable 5.2 returns it as progress-update `thinking` blocks, at most one before each tool call.

To show it again, set `thinking.display` to one of two values. `"updates"`, which is in beta, gives you the progress updates as text and keeps reasoning hidden. `"summarized"` gives you both. Then have your interface render the `thinking` blocks that aren't empty and sit between `tool_use` blocks.